`zoom.joinSession` is the call that the Zoom plugin's Video SDK React Native skill uses to join a session. The plugin is partner-built and lives in the anthropics/knowledge-work-plugins repository. In the minimal form it shows, the call is awaited and takes one config object with six keys: `sessionName`, `token` (the Video SDK JWT), `userName`, `audioOptions`, `videoOptions` and `sessionIdleTimeoutMins`.

```ts
await zoom.joinSession({
  sessionName: 'my-session',
  token: '<VIDEO_SDK_JWT>',
  userName: 'Mobile User',
  audioOptions: { connect: true, mute: false },
  videoOptions: { localVideoOn: true },
  sessionIdleTimeoutMins: 40,
});
```